**I assumed `org:admin` is the scope for every sensitive Admin API request. Does that hold for setting Google Cloud encryption keys on a user profile?**

That request is the exception. For Claude Models on Google Cloud (Google managed), setting encryption keys or buckets is a sensitive action in a Claude Console organization, because it changes where data is stored or how it's protected. The project request takes an access token with the `org:admin` scope:

```
POST /v1/organizations/providers/google/projects/{project_number}/data_controls
```

Setting them for one user profile uses a different path and a different scope:

```
POST /v1/user_profiles/{user_profile_id}/providers/google/data_controls
```

Here the token needs `user:developer` or `workspace:developer` in place of `org:admin`.